Oversized-image handling on the Claude API has three outcomes and one exception. By default, an image exceeding the model's edge or visual-token limit is resized. An image block that sets `"transformations": { "oversized_image": "error" }` is rejected with a 400 `invalid_request_error` if it would be resized. An image beyond the API's request limits, such as 8,000 px on the longest side, fails with a validation error. The exception covers screenshots and zoom images returned in a `tool_result` to the computer use and browser use toolsets: those are rejected, not resized, when they exceed the model's limits.